The Anthropic Support page at https://support.claude.com/en/articles/9015913-how-to-get-support is the starting point for problems with Claude itself on Claude Models on Google Cloud (Anthropic managed). Models, API errors, and rate limits are all within its scope. Reaching the API through a Google Cloud project doesn't move those topics to Google. The reverse also holds: the Google Cloud account, access, and billing are handled by Google Cloud Support and not by Anthropic Support.